**Auto mode stopped asking before reading files outside my project. Can I still prevent those reads?**

Yes. What you're missing is the one-time question that auto mode used to show before its first read outside the working directories. Claude Code 2.1.339 (December 7, 2026) removed that question, so you should no longer count on it as a checkpoint. The setting that blocks such reads was kept: `permissions.blockReadsOutsideWorkingDirectories` still stops reads outside the working directories. If you relied on the old prompt to keep Claude Code inside your project folders while in auto mode, that setting is what to use in 2.1.339 and later.